**Who assigns a cost code to a Claude Enterprise project**

To put a charge code or client-matter number on a Claude Enterprise project, a person needs the ability to edit that project; anyone with it can set the value. The tag that holds the value comes from an Owner, who creates it in Organization settings. This split between the Owner and project editors is how project tags work, according to Anthropic's beta announcement of November 6, 2026.